# Decision guide: does a self-hosted sandbox fit your Claude Managed Agents project?

**What do you want on your own infrastructure?** If the answer is tool execution, files and network egress, with Anthropic still running the agent, choose a self-hosted sandbox. It replaces the Anthropic-managed cloud sandbox. If the answer is the whole Managed Agents service, look at self-hosted Claude Managed Agents, which is a different product arrangement.

**Which platform are you on?** Self-hosted sandboxes are in beta, under the beta header `managed-agents-2026-04-01`, on three platforms:

| Platform | Status |
|---|---|
| Claude API | Beta |
| Claude Platform on AWS | Beta |
| Claude Models on Google Cloud (Anthropic managed) | Beta; you write your own worker |

**Who supplies the worker?** The environment worker is the process on your side that picks up queued sessions and runs their tool calls. Prebuilt ones ship with the `ant` CLI and with the Python, TypeScript and Go SDKs. Sandbox providers, among them Cloudflare, Daytona and Modal, publish their own platform guides. On Google Cloud, plan to build a worker that calls the Environments Work endpoints.

**What happens to session data?** Hosting the sandbox yourself does not make the feature eligible for zero data retention (ZDR). The one exception is self-hosted Managed Agents under Legacy ZDR. A session is a stateful resource, and its transcript remains until you delete it. Tool inputs and outputs also keep flowing to Anthropic's side, where Claude runs and reads results to decide what to do next. Anthropic stores skills and memory stores, while your sandbox works from a copy held for the session.